**I've reviewed plenty of providers. For the Anthropic Terraform provider, where does automated checking fall short, so I know where to spend my time?**

REVIEW.md in anthropics/terraform-provider-anthropic sends most review effort to the places where CI's `breaking-changes` job is blind. The first is everything that happens while talking to the API: `Configure`, `Create`, `Read`, `Update`, `Delete` and `ImportState`. Read the models' `json` tags and marshalling there, not only the schema. Next are value rules whose limits never show in an error message, such as regular expressions, custom validators and semantic equality. Check `RequiresReplaceIf` and `ModifyPlan` conditions that depend on particular values or on one field changing alone. The list ends with the contents of files the provider reads, state upgraders, import parsing, sensitivity and version gates.